**Q: Hand-writing JSON Schema for each Claude tool in Go is tedious. Is there a shortcut, and how do per-field descriptions get in?**

Generate the schema by reflection with `github.com/invopop/jsonschema`. Reflect your struct using a `jsonschema.Reflector` with `AllowAdditionalProperties: false` and `DoNotReference: true`. Then copy `schema.Properties` and `schema.Required` into the Anthropic Go SDK's `anthropic.ToolInputSchemaParam`. Each field's description comes from its `jsonschema_description` struct tag.

```go
type WeatherInput struct {
	City string `json:"city" jsonschema_description:"The city to report on."`
}

var WeatherInputSchema = GenerateSchema[WeatherInput]()

func GenerateSchema[T any]() anthropic.ToolInputSchemaParam {
	reflector := jsonschema.Reflector{
		AllowAdditionalProperties: false,
		DoNotReference:            true,
	}
	var v T
	schema := reflector.Reflect(v)
	return anthropic.ToolInputSchemaParam{
		Properties: schema.Properties,
		Required:   schema.Required,
	}
}
```

Assign the result to the `InputSchema` field of your `anthropic.ToolParam`.